`tool_choice={"type": "auto", "disable_parallel_tool_use": True}` asks Claude for at most one tool call in each turn of a Claude Messages API conversation. It matters because of parallel tool use, in which one response calls several tools at once. The `"auto"` type leaves Claude to determine whether to call a tool or respond directly. A Python SDK request, with `tools` and `messages` already defined:

```python
response = client.messages.create(
    model="claude-opus-5-6",
    max_tokens=1024,
    tools=tools,
    tool_choice={"type": "auto", "disable_parallel_tool_use": True},
    messages=messages,
)
```